**To get a tenant-wide headcount, I sum the `active_users` column in the By organization CSV from Claude for Government. That's fine, right?**

No, that sum can overcount. In the **By organization** and **By billing account** files from the tenant admin portal's **Analytics** page (beta), a user who moved between organizations can be counted in more than one line. The columns that begin with `active_users` therefore can't be added up.

Download the **Totals** file, which has one line for all selected organizations together, and read `active_users_counted_once`. That column gives the count without repeats.